`/reload-plugins` was improved in Claude Code 2.1.98 (April 9, 2026) so that it picked up skills provided by plugins without requiring a restart. Hook errors were improved in the same version: an error shown in the transcript included the first line of stderr, the standard error output, which let a user diagnose the failure without the `--debug` flag.